**Q: Probe output says it removed a key from my `block_binding` object. I typed the setting name from memory. Is close enough OK?**

It isn't. The preserved-thinking migration probe, which replays captured requests against the Claude API, keeps a single key under `thinking.block_binding`: `prefix_mismatch_behavior`. Any other key it finds there is removed, and the probe names the one it took out, which is the message you saw. A misspelled or abbreviated version counts as another key. Write the name exactly, with `"error"` or `"drop_block"` as its value, and send the beta header `thinking-binding-controls-2026-08-01` along with it:

```json
"thinking": {"type": "adaptive", "block_binding": {"prefix_mismatch_behavior": "drop_block"}}
```